**Research task, fits in one context window, costs are predictable. Subagents or no?**

No, going by what Anthropic measured. For work that fits in a single context without a long cost tail, or that forms one dependent chain, the model you would have used as the orchestrator (the one that plans and delegates to subagents) did better running by itself at a lower effort setting. That held in every such case measured, namely the harder BrowseComp set and DeepWideSearch. Those runs were on earlier models, and independent external work reports the same pattern. Your first experiment should therefore be the same Claude model, alone, with effort turned down, scored on your own tasks.